An aquarium's Python developer has Claude entering water-test readings into a desktop logbook, but his script forgets earlier steps and sends results in scattered messages. Anthropic's simplified agent loop for the computer use tool shows what one pass should do:

```python
def sampling_loop(model: str, messages: list[MessageParam], max_iterations: int = 10):
    for _ in range(max_iterations):
        response = client.messages.create(
            model=model,
            max_tokens=4096,
            messages=messages,
            tools=TOOLS,
        )
        messages.append({"role": "assistant", "content": response.content})
        tool_results = process_tool_calls(response)
        if not tool_results:
            return messages
        messages.append({"role": "user", "content": tool_results})
    return messages
```

Here `client` is `anthropic.Anthropic()`, and `TOOLS` declares only `{"type": "computer_toolset_20260801"}`. After the API call, `response.content` joins the history as an `assistant` message. The helper `process_tool_calls` runs Claude's requested actions in order and collects the results; it answers only computer use calls. If results exist, they all go back in a single `user` message. If none exist, the task counts as complete and the function returns `messages`.